**The `delivery` array in `events/list` responses**

The `delivery` array in an `events/list` response lists the delivery modes that an event type supports in the Model Context Protocol (MCP) Events Extension. Under the non-normative SDK guidance of SEP-3415 (2026-10-05), the SDK computes it:

- **Poll** SHOULD be on by default. It is backed by the author's check function when one exists, and otherwise by the SDK's ring buffer of emitted events.
- **Push** is included when the transport can stream, meaning Streamable HTTP or stdio.
- **Webhook** is included when the server has `webhook_ttl` configured.

Modes that the author has explicitly disabled are removed.